**Markdown file or generated report: which one shows the proposed inputs?**

An owner about to approve test cases for a Claude app's eval needs somewhere to read them. Absent a tool they already use for prompts and transcripts, the `/claude-api build-eval` workflow defaults to a markdown file. One condition opens a second route: if the cases have already been written as rows in the workflow's results format, running the report builder on them yields a page to hand over, named `report.html`.